A spend limit and a rate limit measure different things on the Claude API. The spend limit is financial: it fixes the highest monthly cost an organization can incur for API usage. The rate limit counts calls: it fixes the largest number of API requests an organization can make over a defined period of time. These are the two types of limits the Claude API has, and both exist to mitigate misuse and to manage capacity on the API.